**`reconcileMeetingState(meetingId, hostUserId, deps)`**

`reconcileMeetingState` is the reconciliation poller in the Zoom plugin's distributed meeting fallback reference, the fallback for missed webhook events. It gets a bearer token from `deps.tokenBroker`, fetches the meeting from the Zoom REST API and returns without changes if the response is not OK:

```ts
const token = await deps.tokenBroker.getToken();
const res = await fetch(`https://api.zoom.us/v2/meetings/${encodeURIComponent(meetingId)}`, {
  headers: { Authorization: `Bearer ${token}` },
});
if (!res.ok) return;
```

On success it lays the API's `status` and `topic` over the projected state (the state built from webhooks), keeps projected values where the API has none, sets `hostId` and `reconciledAt`, and writes the result to `deps.stateStore`.